**Two parsing mistakes after turning on Claude citations**

An application that displays only the first content block may show just "According to the document, " once citations are enabled, because the Claude API now spreads the answer over multiple `text` blocks. The full answer is those blocks read in order. A second mistake is assuming that every block has references. Connecting words arrive in blocks of their own, and only the blocks that state a supported claim include the `citations` array.

```json
{ "type": "text", "text": "According to the document, " }
{ "type": "text", "text": " and " }
```

Neither block above has that field.